**Ramp Router: one endpoint in front of many models**

An AI router sits between an application and the language models it calls, and it decides which model receives each request. Ramp Router is one such product. The Claude Marketplace lists it as an AI router powered by Claude, and describes its purpose as helping businesses build with leading AI models through one endpoint.

The single endpoint changes how much connection work a business does. Without a router, a team that wants models from several providers builds a separate connection for each of them. Ramp Router replaces those connections with one integration, through which the business reaches both open and closed models. The reach is limited to the models that Ramp Router supports.

Routing is the second part of the design. According to the listing, Ramp Router sends each request to a model that meets the performance the task needs at the right cost. The stated aim is that a business meets its performance requirements without paying for more capability than the work needs.

The third part concerns what happens as models change. The listing says that a business can keep the same integration, try new supported models and update its choices without rebuilding its application. This fits with the single endpoint: the application continues to talk to Ramp Router while the selection of models behind it is revised, and the business chooses the options that work best for it.